A 401 Unauthorized from the Zoom REST API calls for checking token expiry and scopes, which the Authentication Flows document addresses. A 429 Too Many Requests points instead to Rate Limiting Strategy. When webhooks are not arriving, the Webhook Server example is the place to look, and the Token + Scope Playbook handles token or scope failures. Before any of these, the advice is to run the preflight checks of the 5-Minute Runbook in `RUNBOOK.md`. This routing comes from the Zoom plugin's `build-zoom-rest-api-app` skill.